# True or false: six claims about Claude Platform in 2025

**"The June 30, 2025 news about Claude Opus 3 was a deprecation announcement."** True. Anthropic announced the deprecation of the Claude Opus 3 model on that date.

**"Claude Opus 4 returned its full thinking as readable text by default."** False. Claude Opus 4 and Claude Sonnet 4 launched on May 22, 2025 with extended thinking, a model's step-by-step reasoning. By default, Claude 4 models returned a summary of that process, and the `signature` field of the `thinking` block carried the full thinking in encrypted form.

**"Fast answers and visible reasoning needed two separate models."** False for Claude Sonnet 3.7. Launched on February 24, 2025, this one model could answer near-instantly or show its extended thinking step by step. That day also brought vision support to Claude Haiku 3.5, which enabled it to analyze images, and a token-efficient tool use implementation that improved overall performance with tools.

**"The Claude API gained a tool for current web information in May 2025."** True. The web search tool launched on May 7, 2025.

**"Testing Claude from OpenAI-based code meant rewriting the integration."** False. The OpenAI-compatible endpoint of February 27, 2025 needed only a new API key, base URL and model name. Its scope was core chat completions functionality.

**"The Developer role in the Claude Console could always open the Cost page."** False. Access began on June 23, 2025. Before then the role reached the Usage page but not the Cost page. The Usage page had added 429 error rates and views by minute and by hour on May 22, 2025.